# How to measure what an Agent Skill costs and what it buys

An eval for an Agent Skill runs each test case twice, once with the skill and once without it as a baseline. These steps turn those runs into a cost-versus-benefit figure.

**1. Record tokens and duration when each run ends.** Write them to that run's `timing.json`:

```json
{
  "total_tokens": 84852,
  "duration_ms": 23332
}
```

**2. In Claude Code, copy the values right away.** When a subagent task finishes, its task completion notification carries `total_tokens` and `duration_ms`. Nothing else persists these two numbers, so save them immediately.

**3. Grade every run, then aggregate.** After all runs in the iteration have been graded, compute summary statistics for each configuration and store them in `benchmark.json` beside the eval directories, for example at `csv-analyzer-workspace/iteration-1/benchmark.json`:

```json
{
  "run_summary": {
    "with_skill": {
      "pass_rate": { "mean": 0.83, "stddev": 0.06 },
      "time_seconds": { "mean": 45.0, "stddev": 12.0 },
      "tokens": { "mean": 3800, "stddev": 400 }
    },
    "without_skill": {
      "pass_rate": { "mean": 0.33, "stddev": 0.10 },
      "time_seconds": { "mean": 32.0, "stddev": 8.0 },
      "tokens": { "mean": 2100, "stddev": 300 }
    },
    "delta": {
      "pass_rate": 0.50,
      "time_seconds": 13.0,
      "tokens": 1700
    }
  }
}
```

**4. Read the `delta`.** Its `time_seconds` and `tokens` entries are the price of the skill, and its `pass_rate` entry is the gain. Here the skill takes 13 seconds longer and lifts the pass rate by 50 percentage points, which is probably worth it. Doubling token usage for a 2-point improvement might not be. The timing records from step 1 make this judgment possible: a skill that improves quality dramatically while tripling tokens is a different trade-off from one that is both better and cheaper.